Users do not always buy software to meet a need. They may hire a person, outsource the whole process, or rely on a general-purpose tool like Excel or email in place of a specialized one. Because these are entirely different routes to the underlying need, the competitive-brief skill in the product-management plugin from anthropics/knowledge-work-plugins gives them their own level in the competitive set, called substitute solutions.